A second-year graduate student has been told to narrow her thesis idea, but she cannot tell which part of it deserves her commitment. The Parameter Fixation Strategy reference, part of the scientific-problem-selection skill in Anthropic's bio-research plugin (knowledge-work-plugins repository), addresses this in Phase 5. A parameter is one of the choices that define a project, such as its system, question, tool or application, and the reference advises fixing one and letting the others float.

Phase 5 poses four strategic questions to find the one worth fixing:

1. What can you prototype quickly?
2. What are people around you unusually good at?
3. What do you enjoy so much you don't think of it as work?
4. What's your competitive advantage?

She answers each in turn and looks for the parameter her answers point toward. The reference says the right choice depends on her interests and her lab's expertise.